At $4 USD per million input tokens and $20 USD per million output tokens, an agent run that reads 5 million tokens and writes half a million costs $30 USD. Those were the launch rates, on December 21, 2026, of the model Anthropic built for long-running agentic coding and knowledge work. Organizations that aren't eligible to use it with zero data retention (ZDR) need 30-day data retention. That model is Claude Opus 5.6, and its ID is `claude-opus-5-6`.